To let a Claude agent fire lighting cues, a community theatre's developer has it write command files into a folder that a second script watches. A proper "set cue" action for the agent would remove that relay.

The theatre runs a self-hosted Claude Managed Agents worker, and `EnvironmentWorker` serves the built-in toolset by default. Adding or replacing tools means working one level lower in the SDK:

1. Create an `AgentToolContext(workdir=, client=, session_id=)`, the context object that the tools are built from.
2. Build tools from it with `beta_agent_toolset(env)` in Python or `betaAgentToolset(env)` in TypeScript.
3. Add the cue tool or swap one out, then pass the resulting tools to the lower-level `tool_runner()`.

Mind the order of one later change: before setting `auto` or `always_ask` on the custom tool, upgrade the SDK that serves it. The `ant` CLI worker is no option here, since its toolset is fixed.